**Q: My company runs Claude Desktop on its own model provider. Do Mermaid code blocks show up as actual diagrams for us? Also, can I tuck away the Terminal pane?**

Both arrived for third-party (3P) deployments like yours in Claude Desktop v5.11492.0, released 2026-11-12. That version added Mermaid diagrams for `mermaid` code blocks, in replies and in Markdown file previews, across Chat, Cowork and the Code tab.

The same release put a Minimize button on three panes in the Code tab: Terminal, Browser and side chat. One condition applies to the Browser pane, which has the button only when the `builtinBrowserEnabled` setting is on.